Ten minutes is the delay between the first new object arriving in your bucket and the point when real traffic can start. The clock begins when that object appears under `slab/` or `safeguards-data/slab/`, which is later than clicking Save in the Claude Console. The rule applies to a Claude Platform on AWS workspace newly placed on Enterprise Frontier Safeguards (beta), provided the bucket isn't already receiving data from a different workspace.